**The Valuecase App for Claude**

The Valuecase App is a listing on the Claude marketplace for people who run customer-facing work in Valuecase. Its stated purposes are creating customer onboarding portals and digital sales rooms, updating action plans, and tracking how far a client has come in onboarding.

Valuecase MCP is the link that makes this possible. It connects Claude to the user's Valuecase workspace. Once the two are connected, the user can create, manage, and monitor digital sales rooms and onboarding spaces directly from the conversation with Claude. "Space" is the word that recurs through the listing and the tool names for these rooms and onboarding areas.

The listing also makes a claim about what Claude can see. It says that "Claude gets full context on your spaces," and it ties three activities to that context: reviewing engagement, checking progress, and keeping customer-facing workflows moving from one place.

Claude acts on the workspace through named tools. Five of them concern making a space, staffing it and archiving it:

- `create_space`
- `create_page`
- `create_block`
- `add_space_stakeholder`
- `archive_space`

Three of these five begin with `create_`, and each names a different object, namely a space, a page and a block. The other two are named for adding a stakeholder to a space and for archiving a space. The marketplace page presents these tools by name and offers an "Add to Claude" link for the app.